Under the URL validation rules of the Claude API's web fetch tool, two places in a conversation do not make an address fetchable: the system prompt and Claude's own output. A URL found only in one of those places cannot be retrieved by `web_fetch`. The fix for a system-prompt URL is to include the same address in a user message as well, because user messages are an allowed source by default.